A bookkeeping student clones the anthropics/claude-agent-sdk-demos repository, opens a terminal and starts typing Python commands for the spreadsheet demo straight away. Her tutor stops her, because she has skipped a step.

The Excel demo agent, a Claude Agent SDK demo in the `excel-demo/agent` folder, keeps its Python packages (`openpyxl` and `pandas`) in a virtual environment, an isolated package set stored in `.venv`. That environment has to be activated before it is used. The command is run from the agent folder:

```bash
# From the agent folder
source .venv/bin/activate
```

The path `.venv/bin/activate` is relative, so her location in the terminal matters. When she has finished working and wants to leave the environment, one word does it:

```bash
deactivate
```